Last month a furniture rental marketplace moved its code to GitHub. A developer now has the repository's address and a valid token, and wonders whether that is enough for an agent to fetch the code and send back changes.

It isn't. Sessions in self-hosted Claude Managed Agents can use only the Git hosts that you allow, for cloning as well as pushing. The allowlist is `git.allowed_hostnames` in the server's settings file:

```yaml
git:
  allowed_hostnames:
    - github.com
```

Saving the file is not the last step: the developer must then apply the change. As written, this configuration gives read-only access. Sending changes back also requires `git.allowed_push_refs`, the list of branches that agents can push to, and agents can force push to any branch on that list unless the Git host blocks it.